**Q: Claude Tag acts as a service account that lives in a project we share with other workloads. If I add a Principal Access Boundary, what do I bind it to, and will it hit the other stuff?**

Bind it to the principal set of the service account's project, and include that project in the policy's list. The project has to be listed because Google's list of blocked permissions covers permissions on service accounts.

It can affect your other workloads. A project's principal set holds all service accounts, workload identity pools, and Google Cloud agent identities in that project, not only the account that Claude Tag's Google Cloud connection uses. You have two ways to contain it: put Claude's service account in a dedicated project, or add a binding condition on `principal.type` or `principal.subject`.